# Briefing for an architecture review: where Resumable Messages can run

**Status and terms.** Resumable Messages is in beta, with the header `resumption-2026-10-08`. It falls under your agreement with Anthropic, for example the Commercial Terms of Service, together with the Beta Services section of the Service Specific Terms.

**Models.**

| Family | Supported IDs |
| --- | --- |
| Fable | `claude-fable-5`, `claude-fable-5-1`, `claude-fable-5-2` |
| Mythos | `claude-mythos-5`, `claude-mythos-5-1`, `claude-mythos-5-2` |
| Opus | `claude-opus-4-8`, `claude-opus-5`, `claude-opus-5-5`, `claude-opus-5-6` |
| Sonnet | `claude-sonnet-5`, `claude-sonnet-5-5`, `claude-sonnet-5-6` |
| Haiku | `claude-haiku-5-5` |

**Platforms.** The feature is beta everywhere it is offered: the Claude API, Claude Platform on AWS, Microsoft Foundry, Amazon Bedrock, and Claude Models on Google Cloud in both its Anthropic managed and Google managed forms. Bedrock carries two restrictions. AWS GovCloud doesn't have the feature, and on `bedrock-runtime` it is reachable through InvokeModel alone, so an integration built on Converse can't use it.

**Effect on existing procedures.** Once a request enables Resumable Messages, the feature's troubleshooting fixes take the place of the steps that other features document for the same stop. Reviewers should check each existing recovery procedure against those fixes.

**Questions for the review.** Is every model ID in the design in the table above? Does any workload run in AWS GovCloud? Does any `bedrock-runtime` caller use Converse?